**What to use and what to avoid when formatting a Slack announcement**

The `draft-announcement` command of the partner-built Slack plugin, kept in the anthropics/knowledge-work-plugins repository on GitHub, gives Claude a short set of formatting practices for announcements. Several of them can be read as a choice between a preferred form and one to avoid.

| Element | What the command asks for | What it rules out |
|---|---|---|
| Emphasis | `*bold*`, with single asterisks | `**bold**`, with double asterisks |
| Paragraph length | Short, 2-3 sentences at most | Longer paragraphs |
| Emoji | Relevant ones, used sparingly | Heavy use |

The emphasis rule comes from mrkdwn, Slack's syntax for marking up message text. Besides single-asterisk bold, the command names two other mrkdwn forms. Underscores give secondary emphasis, and a greater-than sign introduces a callout:

```
*bold*
_italic_
>
```

Length and layout are handled separately from syntax. Each paragraph is capped at two to three sentences, and whenever the announcement contains a list of items or a series of action steps, Claude is told to set it out as bullet points.

Emoji have a stated purpose in these instructions, which is to aid scanning. The command offers three examples, each tied to a kind of content: `:mega:` marks an announcement, `:calendar:` marks a date, and `:point_right:` marks an action item. These are given as examples of relevant emoji, alongside the instruction to include them sparingly.